**Q: I'm tidying up a branch of anthropic-sdk-rust and have changes to `.stats.yml` and a GitHub workflow. What should I keep my hands off in this repo?**

Leave both out. The CLAUDE.md of the Anthropic SDK for Rust says not to commit `.stats.yml`, `scripts/mock-spec.json.gz` or any other file that only the code generator writes, because they conflict with the next codegen push. The generator also writes workflows under `.github/workflows`; avoid editing one, since a change tends to conflict the same way.

`REVIEW.md` is generated too, as is all of CLAUDE.md except "This repository's own rules". Also, don't add a comment that marks code as hand-written or as generated, and remove one from a block you are already editing.